`/corporate-legal:customize` is a skill in the corporate-legal plugin, part of Anthropic's GitHub repository anthropics/claude-for-legal. It lets a user alter one item in their corporate practice profile without repeating the whole cold-start interview, which is the plugin's first-run setup, and without editing YAML by hand. The skill is meant for requests such as "change my [thing]", "update my profile", "edit my config" or "customize". Its argument is either a section name or a description of the change:

```
argument-hint: "[section name, or describe what you want to change]"
```